A graduate student named Ifeoma installs the Discord channel plugin for Claude Code, looks for its settings folder and finds nothing there. She wonders whether the installation broke.

It did not. The plugin, from Anthropic's `claude-plugins-official` repository, keeps its state in two files under `~/.claude/channels/discord/`. The file `.env` holds `DISCORD_BOT_TOKEN`, and `access.json` holds the access policy, which decides who can message the assistant. The directory might not exist if the plugin's server hasn't run yet, so the `/discord:configure` skill treats a missing file as "not configured", not as an error.

When `access.json` is absent, defaults apply: `dmPolicy: "pairing"` and an empty allowlist. Under pairing, someone who DMs the bot gets a code that must be approved. Ifeoma can run `/discord:configure` to see this state reported.